**Kubernetes ConfigMap or Secret seeding for Claude Code self-hosted runners**

A Kubernetes ConfigMap or Secret can seed configuration into sessions of a Claude Code self-hosted environment, the public beta feature on Team and Enterprise plans that runs cloud sessions on your own infrastructure through a runner process. On Linux, mount the volume read-only at the runner's host config directory, which is `~/.claude` by default. Mounting it at or below a Claude Code folder in that directory, such as `hooks/` or `skills/`, also works. The feature requires Claude Code v2.1.339 or later. Sessions can read the volume's files, so keep credentials out of it.